`ca_certificate_pem` is the body parameter of Create Tunnel Certificate (`POST /v1/tunnels/{tunnel_id}/certificates`) in the Claude API's Tunnels API, a research preview. It is a string that holds a PEM-encoded X.509 CA certificate. Three rules apply to it: it must contain exactly one certificate, it must include no private-key material, and it can be at most 8KB (maxLength 8192).